Owner access is a setting for custom roles in Claude Enterprise that Anthropic announced in beta on October 20, 2026. It gives a custom role the full admin permissions of an Owner. The role keeps its other job as well: it still governs which models, connectors, and features its members use. A person covered by the setting therefore administers the organization with an Owner's permissions while staying inside the role's limits on those three things.